**Q: I'm new to Claude Code and writing a little setup script. Can it pull a plugin from our team's marketplace without opening a session?**

Yes, use the `claude plugin install` shell command and give it the marketplace's source with `--marketplace`. No session starts:

```bash
claude plugin install deploy-helper --marketplace your-org/plugins
```

Here `deploy-helper` is the plugin name, written without an `@marketplace` suffix, and `your-org/plugins` is the GitHub repository holding the marketplace, which is the catalog that lists the plugin. The command adds the marketplace without asking for confirmation and then installs the plugin. It requires Claude Code v2.1.292 or later. To load the plugin afterward, start a new session or run `/reload-plugins` in one that's already open.